# Flashcards: how the SDK client works out where to send a request

These cards cover the beta SDK client for Claude Models on Google Cloud (Anthropic managed), which is `AnthropicGoogleCloud` in Python.

**Card 1. Name the four settings and their environment variables.**
Project ID is `ANTHROPIC_GOOGLE_CLOUD_PROJECT`, workspace ID is `ANTHROPIC_GOOGLE_CLOUD_WORKSPACE_ID`, location is `ANTHROPIC_GOOGLE_CLOUD_LOCATION`, and base URL is `ANTHROPIC_GOOGLE_CLOUD_BASE_URL`.

**Card 2. A constructor argument and a variable disagree. Which is used?**
The value passed at client creation.

**Card 3. No project was passed and `ANTHROPIC_GOOGLE_CLOUD_PROJECT` is unset. What comes next?**
`GOOGLE_CLOUD_PROJECT`. Failing that, the client takes the project that Application Default Credentials reports, which helps only when the credential type carries a project.

**Card 4. No workspace ID is available. What happens?**
The client raises an error, with two exceptions: the base URL has been set, or the route doesn't need a workspace.

**Card 5. Which routes don't need one?**
Organization-level routes under `/v1/organizations/`, user profile routes under `/v1/user_profiles`, and everything under `/v1/compliance/`.

**Card 6. What prefix do those routes use?**

```text
https://claude.googleapis.com/v1/projects/{project}/locations/global/claudeOrganization/invoke
```

The word `claudeOrganization` stands where `workspaces/{workspace}` appears in the workspace URL.

**Card 7. Who decides between the workspace URL and the `claudeOrganization` URL?**
The latest version of the SDK client does, request by request, as long as you have left the base URL unset. In that case the URL is derived from the project, location and workspace ID.

**Card 8. How is the base URL set for the `ant` CLI?**
With the flag `--google-cloud-base-url`.